The finance manager of a software startup asks for next quarter's advertising numbers as a range: a cautious case, an expected case and an optimistic one. The growth marketer who must produce them also wants to be sure that exploring scenarios leaves the live campaigns' spending alone.

Among the 12 skills in PPC & Paid Media Skills - Automations.app, a Claude marketplace plugin by Automations.app, `ppc-budget-forecast` fits the request. It builds low/base/high media forecasts, which are the three cases that finance asked for. It also builds budget allocations, which divide the money, and pacing plans, which lay out how it is spent over time. According to the listing, the skill does all of this without changing spend, so the marketer can prepare the numbers for finance while actual spending stays as it was.